**No guaranteed deprecation period for MCP tunnel calls**

Code that archives MCP tunnels through the Claude API cannot count on a deprecation period before the interface changes. The reason is the research preview status of the Tunnels API, the set of endpoints to which Archive Tunnel belongs. A script that sends `POST /v1/tunnels/{tunnel_id}/archive` with the required `anthropic-beta: mcp-tunnels-2026-06-22` header is therefore built on an API that may change with no such period.